**MCP Tasks for long jobs and batch work**

MCP Tasks, the Model Context Protocol extension in which a server returns a pollable task handle, is a good fit for operations that take minutes or hours. Typical cases are CI pipelines, batch data processing and model training jobs. It also suits batch operations that go through many items, such as bulk imports and mass updates, where partial progress is meaningful. For those, a task's optional status messages report how far the work has come.